`subprocess.Popen` starts the shell in the Python `BashSession` example for the Claude API bash tool. Two of its arguments matter most. `stderr=subprocess.STDOUT` interleaves errors with regular output, so each error message lands where it occurred. `start_new_session=True` puts the shell in its own process group, so a timeout can kill every child. Here `unset` holds the `-u` arguments that strip the API key and tokens:

```python
self.process = subprocess.Popen(
    ["/usr/bin/env", *unset, "/bin/bash"],
    stdin=subprocess.PIPE,
    stdout=subprocess.PIPE,
    stderr=subprocess.STDOUT,
    start_new_session=True,
    text=True,
)
```